**Cheat sheet for `status` on async tool results?**

*Claude Messages API, async tools. Which `status` goes on which `tool_result`? Short version, please.*

Anthropic's async tool loop example uses three forms. It sets `"running"` once background work has started. It sets `"failed"` for invalid input and also for work that raised an error. A successful final result leaves `status` out altogether. In Python:

```python
started = {"type": "tool_result", "tool_use_id": tool_use_id,
           "content": "Started the tests of api. They are still running.",
           "status": "running"}

bad_input = {"type": "tool_result", "tool_use_id": tool_use_id,
             "content": "Missing input: package",
             "status": "failed"}

finished = {"type": "tool_result", "tool_use_id": tool_use_id,
            "content": "api: 227 passed, 1 failed (test_login)"}
```

The last one reports a failing test, yet it has no `status`, because the tool itself completed its run. Async tools require a model that supports them.